# Design note: who decides the model in a pinned Claude Code deployment on Amazon Bedrock

This note describes a Claude Code deployment on Amazon Bedrock in which administrators pin model versions through environment variables, and it records where other choices still apply.

**Administrators own the upgrade.** The pins live in `ANTHROPIC_DEFAULT_OPUS_MODEL`, `ANTHROPIC_DEFAULT_SONNET_MODEL`, `ANTHROPIC_DEFAULT_HAIKU_MODEL` and `ANTHROPIC_DEFAULT_FABLE_MODEL`. Moving users to a new model version takes two actions: update those variables, then redeploy.

**The Fable pin serves two purposes.** Besides choosing the model for the `fable` alias, `ANTHROPIC_DEFAULT_FABLE_MODEL` tells Claude Code which model ID to recognize as a Fable model for automatic model fallback on third-party providers such as Bedrock.

**Users can pin a single session.** Someone who starts on a specific Sonnet or Opus version, through `--model`, `ANTHROPIC_MODEL` or the `model` setting, makes that version the session's default for the matching alias. The startup check then skips the built-in default that was replaced and shows no fallback notice. Google Cloud's Agent Platform behaves the same way. Versions before v2.1.211 ran the check anyway and could show a notice despite the explicit session model.

**Agent definitions outrank the subagent default.** `CLAUDE_CODE_SUBAGENT_MODEL` covers subagents, agent team teammates and workflow agents that get no model another way. Either an alias or a full model name works as its value:

```bash
export CLAUDE_CODE_SUBAGENT_MODEL='haiku'
```

A model given per invocation takes precedence, as does the `model` field of a definition, including the value `inherit`. A deployment that needs to change this order sets `CLAUDE_CODE_SUBAGENT_MODEL_FORCE`.